Upgrading a classic Claude project, the older folder-style kind on Team and Enterprise plans, into a redesigned project is optional. Only the member who created the classic project can perform the upgrade. Some projects aren't eligible: shared projects and some others can't be upgraded, and organizations with custom data retention can't upgrade at launch, according to Anthropic's November 30, 2026 announcement.